**Decision Guide: Does the Convertfile Plugin Fit the Task?**

The Convertfile plugin for Claude, offered in the Claude marketplace by a developer listed as "system operator", has two parts: a Convertfile connection to `mcp.convertfile.io`, and a component called `convertfile-conversions`. The checks below compare a task with what the marketplace listing says the plugin does.

1. **Is there a file to convert?** Check its kind. The listing says that `convertfile-conversions` converts a picture, a sound or a text file with Convertfile. Those are the three kinds that it names.
2. **Is the question about a format?** The same component is described as answering what a file format is.
3. **Is the concern what survives a conversion?** Its description covers how a conversion goes, including what the conversion keeps and what it loses.
4. **Is the question about options?** The settings of a conversion are among the things that `convertfile-conversions` answers about.
5. **Is the question about cost?** The component is described as answering whether a conversion is free.

Check 1 concerns doing a conversion, and checks 2 through 5 concern understanding one. The plugin's overall description makes the same split, since it offers both to convert a file and to explain how any conversion goes in the Convertfile app. A task that matches any of the five checks falls within what the listing describes.